An administrator of a Claude Enterprise (claude.ai) organization may want a script to invite someone, withdraw an invite, find a member by email address, list all members, change a member's role, or remove a member. User management in the Admin API handles those tasks, along with managing groups and group membership and reading custom roles. It opened in beta to every Claude Enterprise organization on July 14, 2026.